**Q: Deleting is turned off in Claude for Outlook via `mail.delete`. Leaving the Microsoft 365 connector aside, is there any other way mail could still disappear through Claude?**

Two routes remain open. The first is other connectors: any tools they offer for deleting mail keep working, because `disabled_features=mail.delete` doesn't cover them.

The second is retention policies. Filing mail is still allowed with deletion off, so Claude can move a message into a folder that your retention policy empties later. The add-in refuses moves to Deleted Items, Junk Email, and folders inside those two, but the setting doesn't account for what a retention policy does to other folders.